**Q: I'm fairly new to IT admin work. The Claude Desktop MSIX isn't working on our Windows machines, and a colleague mentioned we use AppLocker. Could that be connected?**

It could. Claude Desktop for Windows is deployed as an MSIX, which makes it a packaged app, and AppLocker policies (Windows rules that control which applications are allowed) may restrict packaged apps by default.

You have two ways to clear the block. One is to make sure your AppLocker rules allow MSIX packages. The other is to add Claude Desktop to your allowed applications list. Before changing either, consult your organization's security policies.